**Adding a host to a Claude Tag credential returns `credential_auth_required`**

*The secret is already stored in the bundle, so I assumed I could update the credential with just the extra host. Isn't the secret only needed at creation?*

No, certain updates need it again. In the Claude Tag API, which is in beta for Claude Enterprise organizations, a credential lets Claude call a service without seeing the secret. When an update to `POST /bundles/{bundle_id}/credentials/{id}` adds a host or alters a setting in `auth`, the secret must come along, and `credential_auth_required` tells you it was left out. Resend your update with the secret included. For a `bearer` credential, the `auth` portion looks like this:

```json
{
  "auth": {
    "type": "bearer",
    "headers": [
      {"name": "Authorization", "value": "Bearer YOUR_API_KEY"}
    ]
  }
}
```

Include every header that a `bearer` credential needs, because the new list replaces the old one.